**Q: I heard Block's engineers save about an hour a week with their AI agent. Is that the right ballpark?**

The reported figure is much larger than that. In Anthropic's case study, Block said that 75% of its engineers were saving 8 to 10+ hours every week with codename goose, its open source AI agent, running on Claude in Databricks. Block described the effect as faster velocity and less busywork. Two qualifiers belong with the number: it applies to three quarters of the engineers rather than all of them, and it is Block's own reported result from its internal deployment of goose.